Captions for a recorded Zoom meeting arrive in WebVTT format as a .vtt file, whose file type is VTT. A timestamped transcript in JSON is a different file, saved with the .json extension under the file type TRANSCRIPT. The Recording & Transcription guide of the partner-built Zoom plugin in anthropics/knowledge-work-plugins draws this distinction in its reference table of Zoom cloud recording file types.